**I'm nervous about letting Claude Code loose on our shared code. Can I see what it will do before it edits anything?**

Use plan mode. Press Shift+Tab to cycle through Claude Code's modes until you see "plan". In that mode Claude proposes exactly what it intends to change, including which files it will touch, and nothing is modified until you approve. You get to read the proposal first and decide whether it should go ahead. Anthropic's Claude Code champion kit recommends plan mode as the answer whenever a colleague asks how to trust the tool with their code, and it suggests the Permission modes documentation as a follow-up for anyone who wants more depth.